A veterinary appointment app wipes its booking agent's test sessions at the end of every sprint. The developer assumed that the safety write-ups about those sessions would vanish with them, but they are still in the database of the team's self-hosted Claude Managed Agents server.

This is expected. Risk detection, the feature that reviews sessions and flags risky ones, leaves its reviews in place when a session is deleted, and your database keeps them with no expiry by default.

To age them out, set `risk_detection.retention_age` (environment variable `CMA_RISK_DETECTION__RETENTION_AGE`), which has no default value, and apply the change:

```yaml
risk_detection:
  retention_age: 672h
```

The setting controls how long both reviews and past checks are kept, and `672h` is the shortest period that takes effect. On Docker Compose and Kubernetes, put it in the settings file instead of a variable. The deletion can't be undone.